**Can I cap Claude API spending per project?**

You can, by using Workspaces in the Anthropic API Console. A Workspace is a unique environment in which API keys, usage data and settings are grouped to match a project or an environment. As introduced in September 2024, Workspaces let you implement monthly spend limits on a per-workspace basis. Note that the period is the month and the unit is the workspace, so a project kept in its own Workspace can have its own monthly limit. Anthropic presents this as giving developers fine-grained control over their API usage costs.